Amara is writing a small HTTP wrapper so that her team's scripts can read an agent's saved notes on Amazon Bedrock. She has the URL and the AWS signing in place, and she wants to know which Anthropic-specific headers the wrapper should be able to send.

The Claude API's Retrieve a Memory endpoint on Amazon Bedrock, which returns one text document from a memory store, accepts two optional headers. `anthropic-version` is a string, and `anthropic-beta` is an array of `AnthropicBeta` values. The documented example sets both:

```bash
-H 'anthropic-version: 2026-10-21' \
-H 'anthropic-beta: managed-agents-2026-04-01'
```

Amara can use those two values as her wrapper's defaults for `GET /anthropic/v1/memory_stores/{memory_store_id}/memories/{memory_id}`. Because the beta header is typed as an array, she models it as a list in her code.